**I've written a `PresentationExtension` for anthropics/commerce-agents. Do I hand it over with `extra_presentation_tools` on every runtime, Agent SDK and MCP included?**

No, the route depends on the path you run. A `PresentationExtension`, the repo's way of adding a vertical-specific UI component, is passed as `extra_presentation_tools` when you use `ShoppingAgent` or `MerchantAgent`; `examples/travel/api/main.py` shows this in working code. On the Agent SDK and MCP paths the approach is different. There you either subclass the toolset or pass `executor_class=`, so that the executor receives the extension as `extensions`.